`change.md` is the file written for each round of `/claude-api hillclimb`, and it supplies the one-sentence "why" that the final report prints beside every change still applied to the codebase of the Claude-powered app. That report is what lets the user trust the diff enough to merge it, so the sentence has to say specifically why the change helps. A line such as "reworded the system prompt" names the edit without giving a reason and is not enough.